After every run, a data analyst searches her disk for whichever file holds the budget proposal her agent drafted. She would rather have the text in a Python variable.

With Claude Agent SDK plan mode (`permission_mode="plan"`, in which the agent plans without executing), the preferred place to capture a plan is the message stream. It is the cleanest approach because the content comes directly from the agent's response. Following the Claude Cookbook chief of staff notebook, she prompts for the plan inside `<plan></plan>` tags and collects text blocks from `msg.content` while streaming from `agent`, a `ClaudeSDKClient`:

```python
plan_content = []
async for msg in agent.receive_response():
    if hasattr(msg, "content"):
        for block in msg.content:
            if hasattr(block, "text"):
                plan_content.append(block.text)
```

She then combines the blocks and extracts what lies between the tags. The notebook keeps Write tool capture and `~/.claude/plans/` as fallbacks for runs where the plan goes to a file.